Halfway through rotating credentials for a book publisher's connection between claude.ai and its private manuscript-status server, a platform engineer gets stuck. She expects to find a **Connect tokens** section on the tunnel's page, and it isn't there.

The missing section means this MCP tunnel, the link that lets Claude Enterprise members use a private Model Context Protocol server, dates from the claude.ai research preview. Any one of three signs identifies such a tunnel: a **Beta** badge on its page, a **Beta token** on its page, or no **Connect tokens** section.

She should read Anthropic's guidance on upgrading from research preview before doing anything else. Seeing a **Tunnels** page doesn't mean the publisher is cleared to upgrade. Organizations in the research preview already have that page, and they must still ask their Anthropic account team for access before upgrading.